Confirming that a project in claude.ai's new projects experience was removed is simple when the Compliance API's Delete project answers 200, which is proof. After any other result, a Claude Enterprise organization reads the project back with a read-scoped key covering the project's organization. Receiving the project shows that it still exists. Receiving 404 usually signals success if List projects or a similar read returned the project right before the delete, while 403 and other 404 responses are inconclusive. The endpoint for this check is Get project details.